In a customer support chat, a shopper types "also, where is my refund?" while Claude still has a lookup pending through the MCP connector. The app normally forwards typed text right away, bundled with any tool results.

In the Claude Messages API, including when async tools are in use, that text has to wait. As long as a server tool call, an MCP connector call, or a run of Claude's code is unfinished, the `user` message may hold nothing except `tool_result` blocks. A `server_tool_use` or `mcp_tool_use` block has no result when no later block in the response uses its `id` as `tool_use_id`.

The support app stores the shopper's question and sends only `tool_result` blocks in its `user` messages for now. Once a response leaves none of those calls or runs unfinished, the app sends the refund question.